When the OpenAPI spec changes, a generated type in the Anthropic SDK for Python can drift apart from a hand-written list derived from it. One kind of test exists to catch that mismatch: it checks no behaviour and simply compares the two, failing once they differ. Whoever hits the failure is told which hand-written code needs changing, through the assertion message or a comment, with `test_tracks_tool_input_type_alias_is_up_to_date` serving as the example. The repository's `CLAUDE.md` guide calls this a tripwire test.